**Decision guide: lower effort, hide thinking, or turn thinking off?**

Developers on Claude Platform ask to turn off thinking (the reasoning Claude does before answering) for several reasons, and most of those reasons point to a different setting. Find the situation that matches yours.

**You want faster or cheaper responses.** Lower the effort setting first. Claude can still think about an occasional hard request, and many models don't permit turning thinking off in any case.

**Users shouldn't see thinking text.** Set `display` to `"omitted"` in the thinking configuration. That hides the text and leaves thinking on, so there is no reason to disable it for this purpose.

**A short task is too slow even at `low` effort, and you have measured it.** This is one of two cases where turning thinking off fits. The measurement at `low` effort comes before the change.

**Your code was built and tested with no thinking.** This is the second case. Keep thinking off until you are able to test the code again.

**You are building with Managed Agents.** Thinking is always on there and can't be switched off, because the option exists only on the Messages API. Lower effort on the agent's model.

**You are moving to Claude Sonnet 5.6.** Claude Sonnet 5.6 always thinks, so no value turns thinking off on it. If your code ran with thinking off on an earlier model, begin at `low` effort on Claude Sonnet 5.6.